A new Access Transparency event shows up for a fitness-coaching app, and the next scheduled check neither verifies nor fails it. The on-call developer wonders whether to wake someone.

In `axt-verify`, Anthropic's verifier for the Access Transparency transparency log (beta), this outcome is called pending. The event's index is beyond the latest published checkpoint, the signed statement that commits to the log's entries so far. That is normal for a short time after an event appears.

With `axt-verify run`, no manual follow-up is needed at this stage. The run records the event and only reports it, so the exit status stays `0` if nothing failed. A later run verifies the event once a checkpoint covers it. The wait has a limit: if coverage takes longer than 24 hours from when the run first saw the event, `axt-verify` fails it, which is a verification failure with exit status `1`.